To open an investigation log, Claude is told to ask one block of intake questions: what the allegation is in plain terms, who complained or what triggered the matter (a complaint, tip, audit or manager observation), who the respondent or subject is, roughly when the conduct occurred, whether an attorney directs it, what type of investigation it is, and the representation and employer status. Typing `/employment-legal:investigation-open`, "open an investigation" or "start an investigation into" starts this flow, which is Mode 1 of the internal-investigation skill in Anthropic's employment-legal plugin (claude-for-legal repository).